Adding up per-skill overage for a Claude Enterprise organization can give less than the totals in its spend reporting or the Cost & Usage API, and never more. The gap is spend that no skill is attributed to, such as days on which a member invoked no skill. The numbers can still be compared directly, since all of them rest on post-discount, pre-credit metered overage spend. The per-skill share, split from each member's daily spend, is `estimated_overage_spend` in Get Skill Usage, the beta Claude API endpoint `GET /v1/organizations/analytics/skills` (`read:analytics` key required).